# Design note: completeness signals in agent proxy profile activities

Our importer stores activities from the Compliance API (`GET /v1/compliance/activities`) about Claude Code agent proxy profiles, which are reusable bundles of access policy. Several fields can be partial, so each stored list or count is kept with the flag that qualifies it.

**Read-write repositories.** In a `ccr_agent_proxy_profile_updated` activity, each `github_access_changes` entry lists newly readable and writable repositories in `repos_added` and no-longer-writable ones in `repos_removed`, up to 100 apiece. We store `repos_truncated`, which marks omissions, and take the post-change read-write total from `repo_count`.

**Read-only repositories.** `read_only_repo_ids_truncated` marks a cap on `read_only_repo_ids_added` or `read_only_repo_ids_removed`. The post-change total, `read_only_repo_count`, is missing when there were none before or after the change, and also when the number is not known. The flag is missing whenever the count is. We store a missing count as null, never as 0.

**Plugins.** `plugin_ids_incomplete` warns that `plugin_ids_added` or `plugin_ids_removed` may omit changes. The possible causes are a capped list, a changed entry that was not a plugin identifier, plugins added automatically when a credential was connected, a change that could not be determined, or both lists left empty because the organization uses customer-managed encryption keys (or that is not known). It is false when the update did not set plugins, and events recorded before these fields existed lack it, so the column has three states.

**Deletions.** On `ccr_agent_proxy_profile_deleted`, a true `deleted_credentials_unknown` comes with a `deleted_credential_count` of 0 and no per-credential activities, though credentials may have been destroyed. `deleted_destinations_unknown` and `deleted_rules_unknown` behave identically, and we store those counts as null.